**Should I filter MIME types before uploading MCP resources?**

*My script copies resources from a Model Context Protocol (MCP) server into Anthropic file storage, and the types vary a lot. `mcpResourceToContent()` rejected one earlier. Will the upload helper be equally picky?*

No. `mcpResourceToFile()`, a beta helper in the Anthropic TypeScript SDK, accepts any MIME type, so the conversion needs no filter in front of it. It turns the resource into something that `anthropic.files.upload()` takes as its `file`:

```typescript
import { mcpResourceToFile } from "@anthropic-ai/sdk/helpers/beta/mcp";

const fileResource = await mcpClient.readResource({ uri: "file:///path/to/data.json" });
await anthropic.files.upload({ file: mcpResourceToFile(fileResource) });
```

The stricter function is the one you hit before. `mcpResourceToContent()` builds message content, and it throws `UnsupportedMCPValueError` when the Claude API doesn't support the MIME type.